Pricing and promotional pages on Adobe.com have to stay accurate and current in 90+ countries and 30+ languages. To handle that work, the team in charge created an agentic loop that both builds the pages and verifies them, and what reaches engineers is a finished PR (pull request) to review. Anthropic reported on August 7, 2026 that this loop, made by Adobe's merchandising platform team, was running in Claude Code's auto mode. In that mode, tool calls are routed through a classifier instead of stopping for a permission prompt.